A support engineer gets a ticket: the company's ticket-tracker tools are missing in one analyst's Claude Code session, though they work for everyone else. The tracker is a managed MCP server, and nothing about its configuration has changed.

Running `/mcp` in the analyst's session shows the cause, because it lists the server as held by a mod. A mod is a plugin that runs code inside Claude Code, and on Claude Code v2.1.323 or later a user's mod can keep a managed MCP server from connecting. The built-in guard protects the tool list and descriptions of a managed server that has connected, which doesn't cover this case. To prevent it, an administrator stops user-installed mods from loading by setting `allowManagedModsOnly` to `true` in managed settings, in the `options` of `cc-plugin-sec-default@builtin` under `pluginConfigs`.